The Temporal plugin is listed in the Claude plugin marketplace at claude.com/marketplace/plugins/temporal. Its listing describes it as a "Comprehensive skill for the entire Temporal lifecycle" and names four areas that it covers: developing applications, using the Temporal CLI (command-line interface), running and managing Temporal Server, and working with Temporal Cloud. The page offers an "Add to Claude" link for adding the plugin.